The estimate looked discouraging: a low-effort configuration for a knitting-pattern explainer appeared costlier than the current best. The developer had taken token counts from that current best, the incumbent, which ran at higher effort, and multiplied them by the candidate model's prices.

Those counts are the wrong basis. In a model × effort cost search on the Claude API, a low-effort candidate is projected from the banked token profile of a low-effort cell, meaning token usage already measured in a run at low effort. An incumbent's profile at a different effort overstates the candidate by roughly the effort ratio. One measured case read 2.8× too high on an incumbent-at-higher-effort basis, and the effort-matched projection reversed the verdict to cheaper than the incumbent. The size of the gap should be re-measured on the app's own eval, then the projection redone with low-effort counts.